**Java: how do I load everything from the environment?**

*Our Java service gets its config from env vars in the deployment. What makes the SDK pick those up for Claude Models on Google Cloud (Anthropic managed)?*

Call `GoogleCloudBackend.fromEnv()`. In the Java SDK, that method reads Application Default Credentials (ADC, Google's mechanism for supplying the access token) along with these environment variables:

- Project ID: `ANTHROPIC_GOOGLE_CLOUD_PROJECT`, then `GOOGLE_CLOUD_PROJECT`
- Workspace ID: `ANTHROPIC_GOOGLE_CLOUD_WORKSPACE_ID`
- Location: `ANTHROPIC_GOOGLE_CLOUD_LOCATION`, which defaults to `global` and should stay there
- Base URL: `ANTHROPIC_GOOGLE_CLOUD_BASE_URL`, derived from the project, location, and workspace ID when unset

For a service account key file, set ADC's `GOOGLE_APPLICATION_CREDENTIALS` to its path, since the client has no credential variable of its own.